`AllowMCPServers` controls whether MCP servers are allowed in a Claude Managed Agents cloud environment that uses limited networking. It belongs to `anthropic.BetaLimitedNetworkParams` in the Anthropic Go SDK and takes a value wrapped in `anthropic.Bool(...)`. Package managers are not covered by it; they have a field of their own, `AllowPackageManagers`, which is set the same way.

```go
OfLimited: &anthropic.BetaLimitedNetworkParams{
    AllowMCPServers:      anthropic.Bool(true),
    AllowPackageManagers: anthropic.Bool(true),
},
```